The Messages API on Claude Platform has a set of core patterns that developers learn after their first request. Three of them are multi-turn conversations, system prompts and stop reasons. That list isn't complete, since the guide "Using the Messages API" teaches other core patterns alongside these three. A developer can expect to use Messages API patterns in every Claude integration.